**Worked example: interpreting two `input_transformations` entries**

A developer replays a stored conversation through the beta Messages API with `anthropic-beta: thinking-binding-controls-2026-08-01`. The response includes this report on thinking blocks that failed binding checks:

```json
[
  {"type": "thinking_dropped",
   "path": "messages.1.content.0",
   "reason": "organization_binding_mismatch"},
  {"type": "thinking_mismatch_allowed",
   "path": "messages.5.content.0",
   "reason": "prefix_binding_mismatch"}
]
```

*Locating the blocks.* Each `path` follows `messages.{i}.content.{j}`, the notation of API error messages. The first points to index 0 of the `content` array in the message at index 1 of the `messages` that were sent.

*The dropped block.* It was created under another organization, meaning an Anthropic organization, AWS account or Google Cloud project, and the requesting organization is not among its additional organizations. The developer cannot conclude that this is the block's only problem. One reason is reported per block, chosen in the order `organization_binding_mismatch`, `end_user_binding_mismatch`, `model_binding_mismatch`, `prefix_binding_mismatch`. The organization reason outranks the others, so it would hide, for example, an `end_user_binding_mismatch`, which applies when a block was created for a different end user or removed by the consumer-organization binding.

*The allowed block.* The model saw this one. With the prefix check enforced, it would have been removed or the request rejected (`thinking.block_binding.prefix_mismatch_behavior`). Suppose two more thinking blocks follow it consecutively in the same turn and have no entries. Each was checked on its own here, but a removal would take them too, so one entry could become three removals.